# Worked example: adding and removing plugins during a Claude Code session

Priya keeps several Claude Code plugins in `./plugins` and runs v2.1.265 or later, which is required for loading a folder of plugins. The top level of the folder has neither a `.claude-plugin/` directory nor any plugin components, so Claude Code treats it as a container:

```bash
claude --plugin-dir ./plugins
```

The folder has three subfolders. `formatter` has a `.claude-plugin/plugin.json` manifest and loads. `.drafts` has a manifest too, but its leading `.` excludes it. `scratch` has no manifest. Claude Code skips both of the last two and reports no error. Only immediate subfolders are candidates.

Her session is interactive, so the folder can change after startup:

1. She creates `plugins/greeter/`. It doesn't load yet, because it has no manifest.
2. She saves `plugins/greeter/.claude-plugin/plugin.json`. The subfolder now loads as a new plugin, and a message in the session says so. Had she named it `.greeter`, it would have stayed unloaded.
3. Later she deletes `plugins/formatter/`. Removing a subfolder unloads its plugin, and that change also produces a message.

There is one exception. When loading or unloading a plugin in the middle of a conversation would invalidate the prompt cache, Claude Code holds the change. The message then tells her to run `/reload-plugins` to apply it.

She uses the same command for ordinary edits. After rewriting a `SKILL.md` file inside `greeter`, she runs `/reload-plugins` to load the new version.